Kwame wants his research tool to display "Thinking…" while the agent reasons. He turned on previews for thinking and wrote code to collect fragments of it, yet only one early signal ever arrives, and he suspects a bug.

Nothing is broken. On Stream Session Thread Events, the beta Managed Agents endpoint of the Claude API that streams a single thread, the `agent.thinking` value of the `event_deltas[]` query parameter is start-only. It signals that the agent has begun extended thinking, and the `agent.thinking` event itself concludes the preview.

```
GET /v1/sessions/{session_id}/threads/{thread_id}/stream?event_deltas[]=agent.thinking
```

That suits a status label well. Kwame shows "Thinking…" on the start signal and clears it when the `agent.thinking` event arrives. He also clears it on `span.model_request_end`, which closes the preview when a model request ends early from an error or interrupt and produces no final event.